A bootcamp graduate noticed a bug while experimenting with the Model Context Protocol (MCP). She has kept her notes in a private file for weeks because she thinks she must apply or be approved before reporting anything to the project.

No application or waiting period is involved. On the contributor ladder defined by SEP-2148, created on 2026-01-15, the first role is Contributor, meaning anyone who contributes to MCP. Its minimum timeline is listed as immediate, and it has no formal requirements. A Contributor can submit issues, submit pull requests (PRs) and participate in discussions.

She can turn her notes into an issue right away, and opening it makes her a Contributor. If she has a fix, she can send a PR as well. SEP-2148 has Final status and describes the ladder as it was accepted; later changes are not reflected in it.